A contractor inherits a ski resort's chatbot, which answers guests about lift hours and rental prices. The code calls `claude-haiku-4-5-20251001`, and the resort asks whether that is still the newest small Claude model before paying for another season of work.

It is not the newest. That ID belongs to Claude Haiku 4.5, which is now a legacy model, and Claude Haiku 5.5 is the current model in the Haiku line. The resort's bot can keep running, because Claude Haiku 4.5 is still available, but Anthropic's advice is to consider migrating to Claude Haiku 5.5.

To scope the job, the contractor can read the Claude Haiku 5.5 migration guide, which describes what changes when moving from Claude Haiku 4.5: https://platform.claude.com/docs/en/models/haiku-5-5/migration-guide.